**Channel or DM for Claude in Slack: does it matter?**

It does. In Claude Tag, the feature that puts Claude in your Slack workspace, the place where you tag Claude determines whose tools it uses and who sees the result. You have three choices:

- **Channel:** shared team work, such as asking what is still open on a launch checklist.
- **One-to-one DM:** personal tasks, such as prep notes for your own afternoon meetings.
- **Group DM:** shared work among a few people when you don't want to create a channel, such as drafting a rollout checklist together.

Decide who the work is for and whose access it needs, then pick the matching place.